**The Desktop app OAuth client**

A **Desktop app** OAuth client is the credential behind in-app Google sign-in for Claude Desktop on 3P with Google Cloud's Agent Platform (formerly Vertex AI). Create it in the Google Cloud Console under **APIs & Services → Credentials** by choosing **Create credentials → OAuth client ID** and selecting **Desktop app** as the application type. Record the two generated values: a **Client ID** ending in `.apps.googleusercontent.com` and a **Client secret**. Leave redirect URIs alone, since Desktop-app clients automatically permit loopback redirects of the form `http://127.0.0.1:<port>`.